At the end of a plugin customize session, Claude gives you two things to review: a summary of the changes and a file card for the plugin, whose plain-text instruction files open for reading with a click. Keeping the result takes one more action, which is clicking **Save plugin**. The plugin then belongs to your account. Whether it was added through Claude on the web or through Claude Desktop, it is stored with the account rather than on the computer.